An orchestra's IT volunteer plans one rebuild for the evening when the building's outbound gateway starts using a new certificate authority (CA). The containers that connect Claude to the rehearsal-schedule server have the current CA built in.

One rebuild is too few. For MCP tunnel stack images in Claude Enterprise that were built for a forward proxy, a CA change takes two rounds, and each round means building the images, pinning the digests, and applying the change.

1. **Before the forward proxy's CA changes:** `forward-proxy-ca.crt` contains the old certificate and the new one. At no other time does the file hold two CAs.
2. **After the change:** the file contains the new certificate alone. Build, pin, and apply a second time.

For each build, repeat only the five steps in "Add the forward proxy's CA to the images."